A single entry makes up the Tools list on the Claude marketplace page for ZipRecruiter, the plugin for finding and applying to ZipRecruiter jobs from inside Claude. Although the page describes both searching for jobs and applying to them in the chat, it names no other tool. That entry is `search_jobs`.